**Q: My app has to deal with screenshots and PDFs, and I figured a course like "Claude on Google Cloud" only teaches plain text chat. Should I look elsewhere?**

No need, because the course isn't limited to text chat. The Claude Academy course "Claude on Google Cloud" covers advanced Claude features that include vision capabilities, which are relevant to your screenshots, and PDF processing. Citation generation and prompt caching are covered as well. Using these four features is one of the course's learning objectives, next to objectives on multi-turn conversations, tool use, RAG pipelines, the Model Context Protocol and agent-based workflows. The course works with Claude models through Google Cloud's Agent Platform and expects proficiency in Python.